**Security wants an instruction tightened today, in every Claude session, including week-old ones. Won't that wreck preserved thinking?**

You can deliver it by appending instead of editing. Preserved thinking on the Claude API checks that the conversation before a `thinking` block is unchanged, which is why ordinary `system` and `tools` updates are reserved for new conversations while running ones keep the versions from their last successful request. Safety changes are not held back that way. An instruction changed for safety reaches a running conversation as an appended system message, and a tool removed for safety reaches it as an appended `tool_removal` block. A secret, injected text or personal data you must delete is handled differently: remove it and delete all thinking blocks.